**`academy().enrollments()` (Anthropic Rust SDK, beta)**

`client.beta().organization().academy().enrollments()` is the beta resource for an organization's academy enrollments in the Anthropic Rust SDK. It has a single method, `list(EnrollmentListParams)`, which calls `GET /v1/organizations/academy/enrollments`. Awaiting the call returns `Page<BetaAcademyEnrollment>`, a page of `BetaAcademyEnrollment` items. No method on this resource creates, changes or removes an enrollment.

```rust
// params: EnrollmentListParams; returns Page<BetaAcademyEnrollment>
client.beta().organization().academy().enrollments().list(params).await
```